**Q: What am I supposed to return when Claude calls `find` in the browser toolset, and how many results?**

Return at most 20 matching elements, each tagged with a reference such as `[ref_2]`, in the same text format that the `read_page` member uses for the accessibility tree. The input to `find`, part of `browser_toolset_20260801` on the Claude API, is a `query` written in natural language, like `"search field"` or `"add to cart button"`, plus an optional `tab_id` that defaults to the active tab. The matching happens in your application, since nothing in this client toolset runs on Anthropic's side. The 20-match ceiling is likewise a convention for your code to apply; the API doesn't enforce it.